**Updating our eval rubric for newer Claude models**

*Our graders still score for the style older Claude models had: formal, upbeat, thorough summaries at the end. What should the rubric expect now?*

Expect a more concise, natural style from Claude's latest models, with three shifts compared to previous ones:

1. **More direct and grounded.** Progress reports stick to facts instead of celebrating the work.
2. **More conversational.** The language is slightly more fluent and colloquial, and less machine-like.
3. **Less verbose.** Detailed summaries might be left out for efficiency unless the prompt asks for them, so a missing summary isn't necessarily a fault.

Treat these as general defaults, since some models diverge. Claude Opus 5's user-facing responses can run long, for example, so adjust the rubric per model using that model's prompting guide.